# A chat that keeps failing in an app you didn't build

You're using a product that runs on a Claude model with preserved thinking, `claude-sonnet-5-5` for example, and one conversation is refused each time the same request goes out. Open a fresh conversation to carry on, then report the problem to whoever maintains the app. The report matters because new conversations can fail too while the app's code keeps changing earlier content. This advice applies when the message is the Claude API's 400 error ``Invalid `signature` in `thinking` block. The block is bound to a different conversation``.